Pipeline and Withdrawn/Failed are each a single table in the drug competitive map produced by the asset-comps skill in Anthropic's anthropics/life-sciences repository. Pipeline runs latest stage first, with columns for drug and company, mechanism, stage, key data and timeline. A program already described above gets its name and stage only, unless it is in a group row of the Main rivals table, in which case its row carries its cited figures. Withdrawn/Failed has columns for drug and company, what happened and why, and the lesson for the subject asset, the drug being assessed.